**Why an added Docker Compose host shouldn't run tunnel setup**

A replaced host certificate and a second certificate authority (CA) on the tunnel are both possible results of running setup on an added host of a Claude Enterprise MCP tunnel deployed with Docker Compose. Setup's job there involves `data/`: it stores the proxy's server certificate and its own CA in that directory, retaining any CA that it finds. To avoid those results, limit setup to the first host.